Starting GitHub work in Claude Managed Agents means combining an agent, an environment, a vault and a repository in one request. The repository is cloned into the container before the agent begins, and it stays attached for the session's lifetime; mounting a different one requires a new session. The Python SDK call that assembles these pieces, here with the `main` branch checked out, is `client.beta.sessions.create`:

```python
import os

repo = {
    "type": "github_repository",
    "url": "https://github.com/owner/repo",
    "authorization_token": os.environ["GITHUB_TOKEN"],
    "checkout": {"type": "branch", "name": "main"},
}

session = client.beta.sessions.create(
    agent=agent.id,
    environment_id=env_id,
    vault_ids=[vault_id],
    resources=[repo],
)
```